**Our onboarding job can run twice for the same account. We always pass the same `reference_id` to `client.user_profiles.create` in Python, so Claude Platform will hand back the existing profile, right?**

It won't. Every create request makes a new user profile, even when the `reference_id` (your own ID for the customer) matches an earlier one. Two runs of that job leave you with two profiles.

For Linked billing, a Claude Platform OAuth beta feature, create the profile once and save its ID with the customer's record. The response holds the `id`, a value such as `uprof_01HV9Z`, which the Python SDK exposes as `profile.id`. Have the job look for a stored ID on the customer's record first and send the create request only when none is there.